It is late on Friday, and a parking-garage operator's developer wants to shut off the old deployment that carries Claude's space-availability lookups. The replacement finished installing ten minutes ago, but nobody has tried a real call through it.

Changing an MCP tunnel's certificate option in Claude Enterprise has two phases, adding a second install and then removing the first, with one checkpoint between them: the tool call test on the setup page. The developer runs that test for the second install and goes on only if it passes.

Three tasks wait behind the test. Added Docker Compose hosts (extra machines on the tunnel) are moved to the second install, the first install is removed unless that happened early, and any hosts taken out to prepare are added back. Without a pass, none of them begins.